# Questions and answers: Claude for Government sign-in error pages

**Our domain is verified, so why do staff read "Single sign-on isn't configured for your organization yet."?**
Verification is done, but the tenant has no identity provider connected. Connecting single sign-on resolves it. An emailed link is available to Primary Owners and tenant administrators.

**Someone typed one address and got "Signed in with a different account." Are they stuck?**
No. The identity provider sent back a different address, and the person can carry on as that address. A tenant administrator needs to act if sign-in then finds no organization, either by verifying the domain of the returned address or by correcting what the provider sends.

**What does Account deactivated refer to?**
It refers to the person's account or to their directory entry, one of which is deactivated. Reactivate them, and contact the Anthropic representative if that isn't possible.

**Does "Invalid signature in response from identity provider" require a change in Claude for Government?**
That depends on the cause. After the SAML section is saved, the provider must sign the assertion, its SAML statement about the user. If it doesn't, turning on signing in the provider is the whole fix. If the signing certificate expired, or isn't the certificate in the saved metadata, renew it where it expired and paste the new metadata under Connect with SAML.

**How can an administrator find the reason behind Sign-in not completed?**
That page has two meanings: a canceled sign-in, or a failed exchange with the identity provider. Run **Test sign-in**, which names the likely cause.